Wen, a product tinkerer, plans to send a lamp housing to a fabrication shop. He removed an unreleased latch from the design before sending, and a separate sculpted ornament also needs to go out.

When exporting from Claude 3D Builds (beta, on Pro, Max, and Ultra plans), he should know what STEP does. STEP is the format for opening a design in other computer-aided design (CAD) programs. It includes the design's shapes but leaves out the feature history. Meshes, such as scans and sculpted figures, can't be exported as STEP, so the ornament needs another format.

The latch matters too. A STEP export can retain a little data from a part that was deleted. If Wen treats the latch as confidential, he should share an STL or 3MF file instead.